**Getting access to change federation rules and their workspaces**

To read or change an organization's federation rules through the Claude API, or the workspaces added to a rule, a caller needs an `org:admin`-scoped OAuth access token. Running `ant auth login --scope org:admin` produces such a token, and a workload identity federation rule is the other route to one. An Admin API key is not an accepted substitute. The condition applies to the federation rule endpoints and their workspace sub-paths:

```
/v1/organizations/federation_rules
/v1/organizations/federation_rules/{federation_rule_id}/workspaces
/v1/organizations/federation_rules/{federation_rule_id}/workspaces/{workspace_id}
```